An immediate exit with no tool calls answered is the risk of getting one ordering wrong in a Python client for Claude Managed Agents. If the user's new input has not been sent yet, the most recent turn in the session history can be a finished one, and a loop that inspects the history at startup stops right there. The reference custom tool loop behaves this way. Sending the `user.message` event before the loop is started avoids the problem.